**I've built a plugin I want others to use. I open a pull request against anthropics/knowledge-work-plugins to publish it, right?**

No. Pull requests to the anthropics/knowledge-work-plugins repository are not actively maintained, and the repository only hosts Anthropic's own plugins. To publish a plugin of your own, submit it at [claude.ai/directory/manage](https://claude.ai/directory/manage). The repository's `.claude-plugin/marketplace.json` file is also not the list of all Claude plugins, and the README sends people who are looking for plugins to [claude.ai/plugins](https://claude.ai/plugins).